# Porting guide: carrying Anthropic's async tool loop from Python to another SDK language

Suppose you understand the Python loop for Claude's async tools (slow tools that run in the background and report late, on models that support them) and want it in another language. Sort the program into what the Messages API sees and what only your process sees.

**Environment.** Any language needs the latest SDK version and a credential that the SDK can find; on your own computer, a CLI sign-in supplies it. Anthropic's C# program additionally requires .NET 9 or later.

**Sent to the API: keep these exact.** The wait tool has three fields and nothing more:

```python
{"type": "wait_20261101", "name": "wait", "max_wait_seconds": MAX_WAIT_SECONDS}
```

It has no `description` and no `input_schema`, whereas the two custom tools, `run_tests` and `list_packages`, each need `name`, `description` and `input_schema`. There is no async marker on `run_tests` to translate. Its definition says only "Run the test suite of one package. A run takes minutes." The behavior lives in your loop, which starts the work and returns a `tool_result` with `"status": "running"`.

**Local to the process: find equivalents.** Python keeps four objects:

```python
executor = futures.ThreadPoolExecutor()
running: dict[str, futures.Future[str]] = {}
packages: dict[str, str] = {}
stop = threading.Event()
```

In the new language you need something that runs work in the background (`executor`), a map from `tool_use_id` to the pending work (`running`), a map from `tool_use_id` to the package name (`packages`), and a signal that ends a run early (`stop`). Don't drop the name map as redundant: the package name goes in the result when a call fails or is stopped.